**`webhook_endpoint_id` in `anthropic_beta_organization_webhook`**

`webhook_endpoint_id` is the only required argument of the `anthropic_beta_organization_webhook` data source in the Anthropic Terraform provider (public beta). Its type is String, and it holds the ID of the webhook endpoint. The endpoint in question belongs to the organization rather than to a workspace, and it is an HTTPS URL that receives a signed request for each event it subscribes to.